**I set up an inbox rule to catch Anthropic's notice whenever a client drops our Linked billing connection. Nothing ever lands there. Wrong address?**

The address isn't the problem: that notice doesn't exist for developers. In Linked billing, a Claude Platform OAuth beta feature that bills your app's requests to a customer's Claude organization, an unlink by the customer produces no email to you and no webhook event either. The unlink email goes to the customer's own Admin and Billing members. To find out about unlinks, your app has to check whether each customer is still linked, and choosing how often to run that check is your decision.